# srt-proxy With and Without a Parent Proxy

`srt-proxy`, the standalone HTTP proxy of Anthropic's Sandbox Runtime, forwards a request only after an external decider process allows it. The flag `--parent-proxy <url>` sends every allowed request through another proxy, the parent, and none directly. Several behaviours shift with it.

**Address checking.** On its own, srt-proxy resolves an allowed hostname once and discards loopback, link-local, metadata, its host's own addresses and the private ranges (`10/8`, `172.16/12`, `192.168/16`, `100.64/10`, `fc00::/7`). It dials the address that survived. A target that resolves only to addresses it may not dial gets 403 `address_not_allowed`. With `--parent-proxy`, this check is the parent's responsibility.

**Refusal codes.** In proxy-only mode, each refusal srt-proxy answers itself has an `X-Deny-Reason` header. `decider` carries the decider's own status for a denial, and `decider_unavailable` (503) means the verdict did not come in time or the decider is gone. `host_not_allowed` (403) marks a host outside the decider's lists. A parent adds these cases:

| Event | Code | Status |
| --- | --- | --- |
| The parent answered `403 unlisted` | `host_not_allowed` | 403 |
| The parent answered the CONNECT with 407 or any other 403 | `parent_refused` | 403 |
| The tunnel did not open for another reason, or failed before a response | `parent_unavailable` | 502 |
| A request of any method was sent without a CONNECT | `tunnel_required` | 403 |

After `parent_unavailable`, the request may already have been sent.

**Connection handling.** srt-proxy closes the client connection after writing a refusal it generated, despite the `Connection: keep-alive` header on that response. After `tunnel_required` or the parent's own refusals, the connection may stay open. A client should not reuse it after any response with `X-Deny-Reason`.